Usage credits can run out in the middle of a Claude Code session that has fast mode on. On subscription plans, fast mode bills to usage credits only, and once they are gone fast mode requests are rejected. Claude Code retries each rejected request at standard speed and pricing, so the user keeps working. Unlike hitting the fast mode rate limit, running out of usage credits brings no cooldown.